**My test prompts for my Agent Skill all look like "analyze this CSV." Is that good enough for checking whether it triggers?**

Probably not. Real user prompts carry context that generic test queries lack, so tidy one-liners tell you little about how the skill's `description` performs in actual use. When you write eval queries (sample prompts labeled by whether the skill should activate), include:

* File paths, such as `~/Downloads/report_final_v2.xlsx`
* Personal context, like "my manager asked me to..."
* Specific details, including column names, company names and data values
* Casual language, abbreviations and an occasional typo

A query that names a file in someone's Downloads folder, mentions a request from a manager and misspells a word is closer to what the agent will really receive.